**Reaching 1M tokens with Claude Sonnet 4.6 in Claude Code**

A Claude Code user who wants Claude Sonnet 4.6 to handle up to a million tokens has two things to do. Unless the account is on a usage-based Enterprise plan, usage credits have to be enabled; that holds for Pro, Max, Ultra, Team and other Enterprise plans. Then the user runs `/model` and chooses the entry for the 1M token context window:

```
claude-sonnet-4-6[1m]
```